Whether a user must approve the service-account file path in Claude Desktop on 3P with Google Cloud's Agent Platform depends on where the path comes from. MDM profiles, the local configuration file and the Enterprise Admin Console can set it with no approval. A path from a bootstrap server waits for the user's approval, except when machine-scoped device management supplied that server's address, and `trustBootstrapDelivery` can override this default. These rules hold because `inferenceVertexCredentialsFile` is a consent-required key.